# Incident review: a session dashboard that misread a self-hosted server

**Summary.** In this illustrative incident, a Go dashboard written for hosted Claude Managed Agents was pointed at a self-hosted Claude Managed Agents server. It showed three faults on a busy day, each caused by a behavior that differs on self-hosted servers.

**Fault 1: the retry panel stayed empty.** The panel filtered sessions on the `rescheduling` status. A self-hosted server never reports that status, and sessions remain `running` while they retry, so the filter matched nothing.

*Fix:* The panel now watches `session.error` events and counts those whose `RetryStatus` has the type `retrying`. The field is `RetryStatus` in Go and C#, `retryStatus` in Java and PHP, and `retry_status` otherwise.

**Fault 2: some sessions failed to display.** An operator had paused an agent. While an agent is paused, the `status` of its open sessions (`Status` in Go and C#) is an object, and the dashboard expected a string. Users who tried to message those sessions saw `400` errors, which is the expected response to new sessions, messages, and tool confirmations during a pause.

*Fix:* The dashboard handles both shapes of `Status` and disables its send controls while the agent is paused.

**Fault 3: the session list hung and then failed.** Several browser tabs requested large pages at the same time. Under load, a self-hosted server holds a list request for as long as 60 seconds before returning a `529` error. The dashboard retried immediately, which added more requests.

*Fix:* Retries now wait for the time given in the `retry-after-ms` header. The dashboard also asks for smaller pages and sends fewer list requests at once, both of which reduce the load on the server.